# Practice problems: predict how the Claude API treats a thinking setting

Each problem describes part of a JSON request. The `thinking` object selects the thinking mode, and `output_config.effort` sets the effort level.

**Problem 1.** Is this accepted?

```json
{
  "model": "claude-sonnet-5-5",
  "thinking": {"type": "between_tools", "budget_tokens": 2000},
  "output_config": {"effort": "high"}
}
```

*Answer:* No, it returns a 400 `invalid_request_error`. Claude Sonnet 5.5 takes `"between_tools"` at `high` effort or lower, but the object may hold nothing except `type`. The fields `display` and `block_binding` would fail in the same way, and the rule applies to `"disabled"` as well. The valid object is `{"type": "between_tools"}`.

**Problem 2.** A Claude Sonnet 5.5 request using `"between_tools"` gets an effort error that says "when thinking is disabled on this model" and ends with "or enable thinking." A colleague thinks the error belongs to some other request. Is the colleague right?

*Answer:* No. In the effort errors, "thinking is disabled" covers `"between_tools"` too. The closing advice refers to adaptive thinking, which a request gets by leaving out `thinking` or by sending `{"type": "adaptive"}`.

**Problem 3.** A request to Claude Mythos Preview has no `thinking` parameter. Which mode applies?

*Answer:* Adaptive mode, which is the default on Claude Mythos Preview when thinking is not specified.

**Problem 4.** How does a request ask Claude Mythos Preview for extended thinking?

*Answer:* It sets the thinking type to `"enabled"` and includes `budget_tokens`.